Ten seats at $25 each come to $250, due on the first day of the billing cycle. That is the Claude Help Center's worked example for a monthly Claude Team plan holding 10 Standard seats on January 1, the date its cycle begins. The $250 amount leaves out taxes and rests on monthly prices that may change.